**I read that `WithOptions` swaps credentials in Anthropic's C# SDK v13. I assume that covers the Foundry and Google Cloud clients too?**

It doesn't. The cloud platform clients keep the credentials they were built with. The Bedrock, Bedrock Mantle, Foundry, Google Cloud and AWS clients and `AnthropicVertexClient` determine how to authenticate at build time, and most of them use the `Authorization` header for it. The releases of those packages that depend on v13 of `Anthropic` ignore an `ApiKey` or `AuthToken` set through `WithOptions`.

For `AnthropicAwsClient`, the way to use another key is to build a new client with `ApiKey` in `AwsClientOptions`.